**Q: Could someone walk a beginner through what goes back and forth when Claude thinks and calls a tool? I lose track after the first request.**

Picture three turns against the Claude API, say for an order-lookup assistant.

1. **Turn 1:** You send the tools configuration and the user's message. Claude returns thinking, text and a tool use request.
2. **Turn 2:** You resend every block from turn 1, including the unmodified thinking block with its signature, and add the `tool_result`. Claude answers with text only, unless interleaved thinking (thinking between tool calls) is enabled.
3. **Turn 3:** Earlier inputs and output carry forward, and you add the next `user` turn. Claude generates a new thinking block. The old one is dropped automatically on models that strip previous thinking, such as Claude Haiku 4.5, and kept on models like Claude Opus 4.5 unless you clear it.